ando-connect-apps is a skill shipped with the Ando plugin for Claude. It connects the apps that an Ando team uses, chooses account ownership and the access that agents get, and then verifies permissions by performing a real read. The skill is intended for the first setup of apps and for adding an account that the team requires.